Six kinds of Claude API resource fall under `ant apply`, a command in the `ant` CLI from version 1.30.0: agents, environments, skills, memory stores, deployments, and vaults (vault files need 1.34.0 or later). Each is described in your repository and changes through the same review as your code. Applying a file for the first time creates its resource. After you edit the file, the next run updates that same resource, which it finds through the committed lockfile `claude-lock.json`.

```bash
ant apply agents/summarizer.md
```